Which number should an online-course builder hand back to Claude after shortening its history? The agent, written in Python for `claude-opus-5-6`, drafts lessons module by module under a 128,000-token allowance. The developer has just removed finished modules whose messages used 45,000 tokens.

With task budgets (beta, header `task-budgets-2026-03-13`), Claude paces an agentic loop against an advisory countdown, and `remaining` tells the server where that countdown should resume. Its value is `total` minus the token usage of every message removed from the history so far, which is 83,000 here:

```python
tokens_spent_so_far = 45000

output_config = {
    "task_budget": {
        "type": "tokens",
        "total": 128000,
        "remaining": 128000 - tokens_spent_so_far,
    },
}
```

The client has to track this figure itself, because API responses carry no remaining-budget field. Content still being sent, including any added summary, stays out of the 45,000. If more modules are removed later, their usage is added to the running sum.